Calls to a custom tool go ahead with no approval step by default in Claude Managed Agents (beta). That stays true for an agent whose toolset has the `auto` policy in `DefaultConfig`, where toolset calls can pause for the application's answer. The only exception is a custom tool that has been given a permission policy of its own. In the C# SDK, that means setting `PermissionPolicy` on the `BetaManagedAgentsCustomToolParams` that defines the tool.